A university's collaboration-tools lead keeps a list of channels and workspaces under the identifiers Slack itself assigns. He asks whether the record of where Claude's model and reply settings come from ever uses those same identifiers.

One level does. In the Anthropic Terraform provider (public beta), the `anthropic_beta_claude_tag_slack_workspaces` data source exposes `items.sources.model` and `items.sources.reply_mode`, which give the settings level behind each value. Their `slack_grid_channel` level holds a nested `slack` object, documented as "Slack's own identifiers for the channel under that other workspace."

Both strings inside it are read-only. `channel_id` is Slack's identifier for the channel and starts with `C` or `G`, such as `C0456EFGH`. `workspace_id` is Slack's identifier for the workspace the channel is in and starts with `T`, such as `T0123ABCD`. He reaches them one step deeper than the identifiers of the other levels:

```
items.sources.model.slack_grid_channel.slack.channel_id
items.sources.model.slack_grid_channel.slack.workspace_id
items.sources.reply_mode.slack_grid_channel.slack.channel_id
items.sources.reply_mode.slack_grid_channel.slack.workspace_id
```